The owner of a regional gym chain has two worries before January. He suspects part of his ad budget buys nothing, and he keeps wondering what the rival gym across town is putting in front of the same customers.

One skill in the Adspirer Marketing Analytics plugin for Claude handles both: `adspirer-analytics-competitor-research`. Despite its name, Adspirer's listing gives it two jobs. It finds wasted ad spend, and it researches the ads competitors are running. The competitor material comes from public ad libraries. The listing says to use the skill when the user asks where budget is wasted, so the owner can raise that with Claude and also ask about the rival's ads. Because the plugin is read-only, it will not alter his campaigns; Adspirer states that it never changes the user's accounts.